Suppliers keep writing to a commercial counsel at a furniture manufacturer. One wants to know where its contract stands, another wants to amend a clause, and she answers each from scratch.

She can run `/legal-response vendor`, a command from the legal-response skill in Anthropic's Legal Productivity Plugin (knowledge-work-plugins repository), which drafts replies from configured templates. The skill sorts vendor legal questions into five sub-categories: contract status inquiry responses, amendment request responses, compliance certification requests, audit request responses and insurance certificate requests.

Whichever applies, the template should reference the applicable agreement, respond specifically to the vendor's question, state any required caveats or limitations, and set out next steps and a timeline. To fill it in, the skill prompts her for the vendor name, the reference agreement if applicable, the specific question and the relevant contract provisions. The draft is not legal advice and should have qualified legal review before sending.